A production planner opens an internal cost sheet and finds a turning operation marked as disagreeing between two time sources. A warning alone would leave him guessing which number to believe.

The quote-build skill in Anthropic's Claude for Manufacturing plugin does not stop at the warning. Every flagged hours variance, meaning a gap above the plant's threshold between the basis figure and another source, must name its drivers: what actually differs between the two numbers.

The skill's examples of drivers are a tool-change allowance, a feed taken at nominal diameter, a finish pass that one source has and the other lacks, a revision change, and a backflushed standard, where the routing standard may have been posted under a work order number as if it were actual time. The planner finds these in the sheet's variance drivers column.